**When I script Claude Code with `claude -p`, Claude never asks multiple-choice questions or presents a plan for approval. Are those tools disabled in headless runs?**

They're conditional rather than disabled. `AskUserQuestion`, which poses multiple-choice questions, and `ExitPlanMode`, which presents a plan for approval, both require user interaction. In non-interactive mode with the `-p` flag, Claude Code offers them only if the run has a permission host, meaning something that can receive the prompt.

An Agent SDK `canUseTool` callback is one such host. An MCP tool that you pass with `--permission-prompt-tool` is another. Start the run with a permission host and Claude Code can offer both tools; without one, a `-p` run doesn't offer them.